**Start new tasks in "Automatically approve" mode**

**Start new tasks in "Automatically approve" mode** controls whether new chats and Cowork tasks can begin in the mode where Claude keeps working without asking about each step. It is in **Organization settings > Capabilities** on Claude Team and Enterprise plans where **Chat** and **Cowork** are separate options. The setting is on unless an owner turns it off or **Allow "Automatically approve" mode** is off. On Enterprise plans, new tasks outside the Cowork side panel in Chrome still start in **Manually approve**.